**Briefing: the Hostinger Connector plugin**

Hostinger Connector is a plugin listed in the Claude marketplace. It is meant for people who run services on Hostinger and want to deploy, manage and monitor them directly from Claude Code. According to its listing, the plugin lets a user ship sites and apps, manage domains and DNS, run WordPress and operate VPS servers without leaving the coding environment.

*Scope.* The plugin reaches eight areas of Hostinger's services:

- Websites
- Domains & DNS
- Ecommerce
- Email
- Email Marketing
- WordPress
- Subscriptions & Payments
- VPS

*Architecture.* Hostinger Connector links Claude to Hostinger's remote MCP server. The server is remote, meaning that it does not run on the user's own computer, and so the user has nothing to install locally. The listing spells out what this covers: no Node.js, no npm and no local server.

*Developer tier.* Hostinger Connector is marked Verified in the Claude marketplace. The marketplace explains the Verified tier as covering plugins that come from developers whose identity Anthropic has verified.

In practice, a developer working in Claude Code can turn to a domain, a WordPress site or a VPS on Hostinger through this one plugin and its connection to the remote server.